The call to the next handler is the dividing point inside an Anthropic SDK middleware. It forwards the request to the following middleware, or toward the HTTP client at the end of the chain. Anything written before the call runs on the way out, and anything written after it runs on the way back. The middleware returns the call's response or a replacement for it. In Python:

```python
def my_middleware(request, call_next):
    # way out
    response = call_next(request)
    # way back
    return response
```